To bring one Claude Code plugin up to date immediately, pick the route that matches where you are working. During a session, the plugin's view on the **Installed** tab of the `/plugin` panel offers **Update now**. From a terminal, the same job is done by `claude plugin update <plugin>@<marketplace>`, with the real plugin and marketplace names filled in.